DeepIP is set up in Claude in two steps. First, the user adds the DeepIP MCP URL for their region as a custom connector in Claude. Second, the user signs in with a DeepIP account. Two regional URLs exist:

United States:
```
https://app.deepip.ai/mcp
```

Europe:
```
https://app.eu.deepip.ai/mcp
```